**Response of Update Federation Issuer**

The Claude API's beta Update Federation Issuer endpoint returns a `BetaFederationIssuer` object on success (HTTP 200). The object describes the registered external OIDC identity provider, with fields including `id`, `name`, `issuer_url`, `jwks`, `check_jti`, `max_jwt_lifetime_seconds`, `archived_at`, `jwks_polling_disabled_at` and `poll_status`. The excerpt below shows several of them, including the three members of `poll_status`.

```json
{
  "id": "fdis_01SDCCSbTxrXDpWc1phhtcfK",
  "name": "github-actions",
  "issuer_url": "https://token.actions.githubusercontent.com",
  "check_jti": true,
  "poll_status": {
    "consecutive_failures": 0,
    "last_fetched_at": "2019-12-27T18:11:19.117Z",
    "next_poll_at": "2019-12-27T18:11:19.117Z"
  }
}
```